**Is patching the session enough when a web tool setting goes invalid, or is there a second place to change it?**

There is a second place: the agent. In Claude Managed Agents (beta), a session rechecks its `web_search` or `web_fetch` configuration when it first initializes the tool, and it emits `session.error` and goes back to `idle` if a previously accepted setting has become invalid. Updating the session's tools repairs that one session. Updating the agent is what makes new sessions begin with the corrected configuration.

The full recovery has three steps:

1. Fix the setting by updating the session's tools.
2. Make the same correction on the agent.
3. Send a new `user.message` to continue, because the session doesn't retry by itself.